**Q: Claude Tag admin here. I want the network events for one scope, not a download of the whole organization's. Possible?**

Yes, use the Scope filter. The Claude Code 2.1.323 release (November 12, 2026) added a Scope filter to the Network events tab of Claude Tag's Activity page. Open the Activity page, go to the Network events tab, and set the Scope filter to the scope that you want before downloading. The filter was added so that admins can download one scope's events instead of the whole organization's, which is the case you describe. Look for it on the Network events tab specifically, since that is the tab the release added it to.